**Hoping to chart a year of status changes**

For an all-hands slide, the developer of a crossword-generator app would like to plot how one security check went from bad to good over twelve months. She assumes that every past sign-off in claude.ai is stacked up somewhere.

Each sign-off is an attestation on the Security posture page, and Anthropic stores a control's latest attestation. It has two parts: fields (such as the control, the value and the time) and a comment, the written answer saved with it. When someone attests to the same control again and the save is not refused, the new fields replace the old ones. The comment may be kept, replaced, or deleted.

To build her chart, she should note the value and any comment in her own records before each new attestation. The Activity Feed can separately record who attested, but never includes the comment.